**Redeploying the Claude Office add-in with a fresh `<Id>`**

A fresh `<Id>` redeploy is what the debug command of Anthropic's claude-for-msft-365-install plugin calls the "nuclear option" for stale configuration. The `<Id>` element in `manifest.xml` holds the add-in's UUID. Replacing it forces M365 Admin Center and every client to treat the add-in as brand new, so it falls under the 24-hour fresh-deploy SLA and usually appears much faster. The admin edits `manifest.xml`, replaces the text inside `<Id>` with a new UUID, and re-uploads. The option is meant for cases where the update wait of up to 72 hours is unacceptable.

```bash
uuidgen              # macOS/Linux
```

```powershell
[guid]::NewGuid()
```